**Seven tools for handling Pinecone indexes with Claude**

Seven tools let Claude work with Pinecone vector indexes from Claude Code: `create-index-for-model`, `upsert-records`, `search-records`, `rerank-documents`, `list-indexes`, `describe-index` and `describe-index-stats`. Together they cover creating, describing, upserting to and querying indexes, where upserting means writing new or updated records. They come from the Pinecone MCP (Model Context Protocol) server, and the way to reach that server in Claude Code is the Pinecone plugin from the Claude plugin marketplace.